**Q: New to this. If I ask Claude for slides and handouts from a textbook page, do I get actual files or just text to paste into PowerPoint and Word? And is there a setting I should check?**

You get actual files. With file creation, Claude returns the slide deck as a real .pptx file and the handouts as real .docx files. The setting to check is the model picker: for turning a textbook page into a deck and leveled handouts in Claude Cowork, make sure it is set to Opus 5.5. Claude Opus 5.5 suits this job because the input is a dense page image that needs close reading and the output is a set of finished documents.